**Q: Definely's MCP server: what does it give an AI assistant?**

According to Definely's listing in the Claude marketplace, its MCP server "gives AI assistants live, deterministic access to contract structure." MCP stands for Model Context Protocol, and an MCP server exposes tools that an assistant can call. The claim has three parts: the access is live, it is deterministic, and its object is the structure of a contract. Several of the plugin's tool names refer to structural elements, such as a table of contents, sections, defined terms and cross-references. Definely is listed as a contract review plugin for legal teams.